**I copied a TypeScript agent config that has `web_fetch` and `web_search` switched off. Now I want it to report today's competitor prices. What must change?**

Turn both tools on. A Claude Managed Agents job that reads live web data needs `web_search` and `web_fetch` set to `enabled: true` in the `configs` of the built-in `agent_toolset_20260401` entry:

```typescript
const agent = await client.beta.agents.create({
  name: "Pricing Researcher",
  model: "claude-opus-5-6",
  tools: [
    {
      type: "agent_toolset_20260401",
      default_config: { enabled: true, permission_policy: { type: "auto" } },
      configs: [
        { name: "web_fetch", enabled: true },
        { name: "web_search", enabled: true },
      ],
    },
  ],
});
```

Check the environment as well. If its networking type is `limited`, these tools reach only hosts listed in `allowed_hosts`, so add the pricing sites there. Leave the web tools off for jobs that, as described, don't need the web.